Crossing every latency lever with every other is unaffordable on a real eval, so a measured latency search on a Claude API workload tests a short series of sets. It runs nothing switched on, then the kept changes that cost neither quality nor money, then that group with one extra: a kept change that does cost something (a trade) or an undecided "can't tell" change still in play. Incompatible changes, a message thread and the things it excludes for example, are split across alternative sets. These sets are the search's combinations.